`claude_insights_report_renamed` is the Compliance API activity that records a Smart Report being renamed. The rename is made by an organization admin or by the delegate who ran the report, where a delegate is a member the organization allowed to run reports on a limited scope. The renamed report is given in the `report_id` string. A fragment as returned by GET `/v1/compliance/activities`, with other fields omitted:

```json
{
  "type": "claude_insights_report_renamed",
  "report_id": "insr_01HX..."
}
```